**I moved my chats over from the old Claude Science app. How do I get one of them to run on the server I connected with remote control?**

Ask Claude in that chat for the machine by name, then select **Allow**.

Decide first whether you still need your own computer there. In most chats moved from the Claude Science app, the remote control machine replaces your own computer, and you can't switch back afterward. If you want to use both your computer and the server, start a new chat in the same project instead. A new chat in the same project is also the fix if the machine doesn't connect in the moved chat.